**Asking Claude to answer a user who speaks up during a wait**

Suppose a test run on the Claude Messages API is still going as an async tool call, meaning its outcome comes later. Your application is holding Claude's `wait` call by leaving it unanswered, and the user writes. Stop holding, answer the call, and place the user's text last in that message. Because a call remains running, Anthropic recommends extending the wait answer's `content` with one space and a fixed instruction:

```json
{
  "type": "tool_result",
  "tool_use_id": "toolu_02",
  "content": "No news. The wait ended after 30 seconds. If a message from the user follows that you have not answered and it needs a tool call, make that call now. Otherwise write your reply in a response with no call, even if you can only say that the work is still running. Do not call wait in that response."
}
```